**Where an administrator configures Claude Code's policy helper**

Three kinds of location can hold the configuration for the program that computes Claude Code's managed settings: the macOS plist, the HKLM registry on Windows, and the managed settings file. These are organization-deployed locations, the scope Claude Code calls Managed, as opposed to user, project or local settings files. The executable's location, its time limit and its refresh interval all follow the `policyHelper` object and are read wherever it is read. Their keys are `policyHelper.path`, `policyHelper.timeoutMs` and `policyHelper.refreshIntervalMs`.